Retrying with backoff is the right response when unreadable chat tags interrupt a Claude Enterprise request to the Compliance API. The failure is not confined to the affected chat when you are listing: the other chats on that page of List chats results are lost with it, so the page has to be requested again. The status code that signals tags the API couldn't read is 503.